**I figured a Managed Agents session's transcript disappears once I'm done with the session, so zero data retention applies. True?**

No. Sessions in Claude Managed Agents (beta) are stateful resources, and their transcripts persist until you delete them. Managed Agents is not eligible for zero data retention (ZDR), and that status applies to these endpoints:

* `/v1/agents`
* `/v1/sessions`
* `/v1/environments`

One exception exists: self-hosted Managed Agents under Legacy ZDR. Outside that case, treat Managed Agents as not ZDR eligible. If you no longer want a transcript kept, deleting it is a step that you take yourself, because finishing your work with the session doesn't remove it.